Before a board consent goes out, six points get checked. The resolution language must describe the action precisely, with no vague approvals, and the effective date must be correct. All required exhibits have to be attached and referenced, and the authorised signatories named correctly. Any director conflicts must be disclosed or resolved. For major actions, outside counsel must have reviewed. These checks are the "before circulating" review prompts that the `/written-consent` skill in Anthropic's claude-for-legal corporate-legal plugin includes in its output.